Organizing Zoom Rooms by place and label involves APIs such as Add a location, Delete a location, Update location settings, Update Zoom Room location profile, Update Zoom Rooms location structure, Change a Zoom Room's location and Change the assigned parent location. Tagging uses Create a new Zoom Rooms Tag, Edit Tag, Delete Tag, Assign Tags to a Zoom Room, Assign Tags to Zoom Rooms By Location ID and Un-assign Tags from a Zoom Room. These, plus creating, getting, updating and deleting device profiles, fall under the classic OAuth scope `room:write:admin` in the Zoom plugin's classic scopes reference.